**We lowered how many agents run at once, but each workflow run on our self-hosted Claude Managed Agents server still starts a huge number overall. Wrong knob?**

Yes, the total has its own setting. `workflows.max_agents_per_run` is the number of agents that each new workflow run can start, and by default one run can start 1,000. Lower it in the settings file and apply the change to get smaller runs. It applies to each new run.

The settings that you changed, `workflows.max_live_threads_per_run` and `workflows.max_live_threads`, control how many agents work at the same time, which reduces the overrun of a session budget. All three belong to dynamic workflows (beta), in which an agent writes a script that starts many agents.